"Outbound connector" and "tunnel connector" both mean cloudflared in Claude Platform's MCP tunnels (research preview). This open-source Cloudflare container has two duties. It initiates the outbound connections from your network to the tunnel edge, which is Cloudflare's set of edge servers, and it carries encrypted traffic between that edge and the proxy, Anthropic's routing container. cloudflared is not related to a Managed Agent.